# Worked example: running a custom data Skill within the container's limits

A developer has uploaded a custom Agent Skill, a folder with a `SKILL.md` file and scripts, that processes data. The first draft of its script downloaded exchange rates from a web service and installed a library on startup.

**Step 1: check the environment.** Skills used through the Claude API run in the code execution container. That container has no network access, so the download cannot work: external API calls are not possible. Runtime package installation is unavailable too. The developer removes the download and rewrites the script around pre-installed packages.

**Step 2: check assumptions about state.** The draft expected each call to land in the same environment as the previous one. The container is isolated, and a fresh one is created unless the request specifies an existing container ID. The request below names no container ID, so it gets a new container.

**Step 3: send the request with error handling.** Using the Python SDK:

```python
client = anthropic.Anthropic()

try:
    response = client.messages.create(
        model="claude-opus-5-6",
        max_tokens=4096,
        container={
            "skills": [
                {
                    "type": "custom",
                    "skill_id": "skill_01AbCdEfGhIjKlMnOpQrStUv",
                    "version": "latest",
                }
            ]
        },
        messages=[{"role": "user", "content": "Process data"}],
        tools=[{"type": "code_execution_20250825", "name": "code_execution"}],
    )
except anthropic.BadRequestError as e:
    if "skill" in str(e):
        print(f"Skill error: {e}")
    else:
        raise
```

The `except` clause sorts bad-request errors into two groups. Those whose text contains `"skill"` are handled as Skill problems, here by printing them. Any other `anthropic.BadRequestError` is raised again for the caller to see.